A construction software company runs a scheduling agent with dozens of tools for tasks, crews, milestones and comments. The engineering lead wants a smaller input bill but fears that any cost cut will make the agent worse at its job.

Programmatic tool calling on the Claude API is worth testing here. It lets Claude call tools from a script in a code execution container, so intermediate results can be processed before anything reaches the model's context. It requires the code execution tool at version `code_execution_20260120` or later.

Anthropic measured a similar setup in an internal evaluation on a production Claude model. On a project-management agent benchmark with 75 tools, turning the feature on lowered billed input tokens by roughly 38 percent, and task accuracy did not change. Savings depend on workload shape, so the lead should compare billed input tokens on the company's own traffic.